In a fitness-coaching backend written in Go, the startup routine asks Claude for a motivational tip of the day, and only afterwards runs the monitoring setup. The developer wants that early request recorded along with the rest and needs to know what belongs at the top of `main`.

OpenTelemetry tracing for the Anthropic Go SDK, set up through the `otel` package, takes two registrations. One is the tracer provider, the object that creates spans. The other is the propagator, which lets the SDK send a `traceparent` header so that Claude API spans can join the trace.

```go
otel.SetTracerProvider(provider)
otel.SetTextMapPropagator(propagation.TraceContext{})

client := anthropic.NewClient()
```

Order matters for the first line: the tracer provider has to be registered before the first SDK call that should be traced, so the setup moves above the tip-of-the-day request. The second line is needed because OpenTelemetry for Go registers no propagator by default.